**Which citations in a cease-and-desist draft get checked first**

Priority in cite-checking goes to citations tagged `[model knowledge — verify]` or `[web search — verify]`, the two tags flagged `verify`. The other four tags that mark a citation's origin are `[Westlaw]`, `[CourtListener]`, `[Descrybe]` and `[user provided]`. Claude is instructed to keep all six in place on the draft's citations. The tagging scheme and the checking order are set by the cease-desist skill, one of the skills in the ip-legal plugin of Anthropic's claude-for-legal repository.